**A conversation about dropping the top tier**

Two engineers are preparing an eval-driven search for a cheaper Claude configuration, laid out as a grid of model tiers by effort levels. One of them, Priya, wants to remove the most expensive tier before the search begins.

**Priya:** I multiplied the top tier's prices by our baseline token counts. Its low-effort cell comes out above the next tier's medium-effort cell, so I'd cut it.

**Marek:** At what effort were those token counts measured?

**Priya:** The baseline's own effort, which is higher than low.

**Marek:** Then the projection is inflated. A profile taken at a different effort overstates a low cell by roughly the effort ratio. At this stage that error pushes toward excluding the tier, and we would never see that we had thrown out the cheapest option.

**Priya:** Suppose I correct for that and it still looks too expensive.

**Marek:** A single number doesn't show that the tier can't get under the bar. Measured projection errors have run about 2× optimistic and 2.8× pessimistic, so we have to check the whole error band.

**Priya:** Smarter tiers use fewer tokens per task. Can I apply a fixed discount for that?

**Marek:** No. The saving depends on the workload regime and on which two models are compared, and the readings so far are single draws. They tell us which way the effect points. They don't tell us how large it is.

**Priya:** And once we settle it?

**Marek:** This check is the cost-plausibility screen, and both its verdict and the basis for it go into the pre-registration, the plan we fix before round 1.